With a filling line stopped, an electrician has three plausible explanations and time to test one. A list of suspects alone would not tell her where to begin.

The breakdown-diagnosis skill in Anthropic's Claude for Manufacturing plugin ranks candidate causes by likelihood and attaches three things to each: the evidence supporting it, what to check first, and the expected fix with its repair path. The first check is the cheapest and fastest test that would discriminate between that candidate and the next one. The skill says this item is the one that saves time: ranking three causes is useful, but naming the five-minute check that eliminates two of them is what shortens MTTR (mean time to repair). Any safety implication, and a line to follow the plant's lockout procedure, come before the ranked list.